An error from `client.Beta.Agents.New()` in the Anthropic Go SDK doesn't prove that nothing was created. After a server error, or after a connection that dropped or timed out once the request had been sent, the Claude API might have created the resource anyway. The same holds for the other create methods that the SDK doesn't retry in these cases. Look for the resource first, and call the method again only if it's missing, so that no duplicate results.